**Q: I publish a Claude Code plugin as an npm package. My understanding is that the package's install scripts run when someone installs the plugin, like a normal npm install. Correct?**

That is no longer the case. Claude Code 2.1.275 changed how plugins installed from an npm source are fetched. It now uses this command:

```bash
npm pack --ignore-scripts
```

The fetched package is also integrity-verified. The result is that a package's install scripts no longer run when the plugin is installed from npm. If your plugin relied on an install script to do setup work, that script is not executed under the 2.1.275 behavior.